**Which recipients waive privilege protection**

Sending legal output to a public channel, a company-wide list, the counterparty or opposing counsel, a vendor, or, for work product, a client waives its protection, according to Anthropic's litigation-legal plugin. For that reason the question of where a document is going comes before the document itself. Whenever a user has named a destination, Claude is instructed to ask first whether it lies inside the privilege circle. The plugin's deposition-prep skill calls this step the destination check.